Priya has just co-founded a small logistics startup and wants some kind of AI worker, but she can't picture what one would do all day. She opens Claude Code in Anthropic's launch-your-agent repository and types `/launch-your-agent`, a skill that interviews technical founders and helps them build on Claude Managed Agents.

The skill draws on its examples bank, `examples-bank.md`, which lists seven archetypes: Data analyst, Ops responder with approval, Document-producing analyst, Engineering agent (issue → PR), Assistant that remembers your users, Recurring compliance / digest scan, and Specialist team. Every one traces to an official Anthropic cookbook, doc or blog post. Each entry pairs a v0 (the version to build today) with the cookbook or doc behind it and natural next directions. The bank has the skill offer Priya the two or three closest archetypes as concrete examples, or a menu of the closest few if she asks.